Jonas, a Mac administrator at a school district, has a tiny MDM profile for Claude Desktop that only stops automatic updates. He wants to add one more line to control how people sign in, and he expects it to be a small addition to a small profile.

The addition changes the profile's role. A profile that sets only app-behavior keys, such as `disableAutoUpdates`, becomes the device's whole configuration once `disableDeploymentModeChooser` is added to it. The same happens with `deploymentMode` (since version 4.16336.0) set to `3p`, third-party setup only, or `1p`, Claude.ai sign-in only.

```json
{ "disableAutoUpdates": true, "deploymentMode": "3p" }
```

Before deploying, Jonas should check that the profile holds everything the devices need. The example above names no connection, and with `3p` and no connection, Claude.ai sign-in opens.